**I saw Kenta Yamamoto listed for a Code with Claude session on Claude Code sub-agents. I'm guessing he's a full-time developer who writes code all day, right?**

No. Kenta Yamamoto is Chief Innovation Officer and Co-Founder at primeNumber, and he works as a business lead. He does have an engineering background, but according to the description of his session, "Code less, query more with sub-agents and data", that business role leaves him no time to write code. His 30 days of going all in on Claude Code sub-agents are therefore the experience of a technically trained executive, someone who knows engineering but whose job gives him no hours for programming.